Drivers puzzled by a glowing dashboard symbol send a photo to a car-care app. Each call to Claude includes that photo, on which the app circles the lit symbol, plus a large picture of the maker's badge for context. The developer assumes strict size handling is all-or-nothing and plans to split the call in two.

One Claude Messages request is enough. The `oversized_image` setting, inside an image block's optional `transformations` field, belongs to that block alone, and each image is checked only against its own value.

```json
[
  {
    "type": "image",
    "source": { "type": "base64", "media_type": "image/png", "data": "..." },
    "transformations": { "oversized_image": "error" }
  },
  {
    "type": "image",
    "source": { "type": "base64", "media_type": "image/png", "data": "..." }
  }
]
```

The first block, the dashboard, causes a rejection if it would be resized. The second, the badge, omits the field and keeps the default `"downsize"`, so Claude resizes it automatically when it is too large.